Checking a transaction, finding a payment link, following a refund, seeing where a settlement stands and reconciling payments can all be done by chatting with Claude once a Paytm merchant account is connected. That is the claim made by a Claude marketplace listing, which adds that the user neither switches dashboards nor makes API calls. The listing in question is Paytm Payment Gateway.